The `zoom-meeting-sdk-react-native` skill in the partner-built Zoom plugin (anthropics/knowledge-work-plugins) includes three troubleshooting documents: Common Issues at `troubleshooting/common-issues.md`, Version Drift at `troubleshooting/version-drift.md`, and Deprecated and Contradictions at `troubleshooting/deprecated-and-contradictions.md`. Under its Operations heading it also links `RUNBOOK.md`, described as a "5-minute preflight and debugging checklist." All four support work on Zoom meetings embedded in React Native apps.